**How caller-supplied text reaches a Claude Code scheduled task**

Text handed to a single run of a Claude Code cloud scheduled task is marked as untrusted data before Claude reads it. This holds both for the `text` field in a POST to the task's `/fire` endpoint and for text entered with **Run now** in the web UI. Along with the label comes a direction that Claude should not follow instructions in the text, with one exception: the task's saved prompt can say to act on it. The wrapper that does this in the research preview feature is the `<routine-fire-payload>` block.